**Q: Our upgrade ticket for Claude Haiku 4.5 → Claude Haiku 5.5 just says "swap the model, low risk." What should I flag in review?**

Flag five breaking changes on the Claude API:

1. Manual extended thinking, set with `budget_tokens`, returns an error on Claude Haiku 5.5. Replace it with adaptive thinking.
2. The sampling parameters `temperature`, `top_p`, and `top_k` can return an error, so omit them.
3. Assistant message prefill returns an error. End `messages` with a user turn.
4. The `computer_20250124` tool returns an error. Use `computer_toolset_20260801`; on Amazon Bedrock, `computer_20251124` also works.
5. Changing earlier turns invalidates thinking blocks. Keep conversations append-only if you send those blocks back.

Search the codebase for each pattern before approving the ticket.